Claude 2.1 was trained on a mix of data aimed at reducing inaccuracies. That mix included declining to answer a question from a document when the document did not hold enough information to justify the answer. In December 2023 Anthropic said it believed that this data, whether general or task-specific, had made the model less likely to answer questions based on an out-of-place sentence embedded in a broader context.